**Prompt evaluation pipeline for Claude**

A prompt evaluation pipeline, as taught in the Claude Academy course "Building with the Claude API", processes a dataset of test cases in four steps. It takes a test case from the dataset, merges that case with the prompt template, sends the combined prompt to Claude, and passes Claude's output to a grader. A test case is one sample input, such as "What's 2+2?". The prompt template is the fixed text with a placeholder for that input. The grader is the component that evaluates the output and assigns a score.